**Should recorded conversations become a committed eval set?**

They should not. After measuring where Claude Fable 5.2 loses earlier reasoning, a team might want to check the recordings in as a regression suite, but the files are users' real, unredacted conversations, and the ban on committing covers eval sets built from them too. Preserved-thinking captures belong outside the repo or under a version-control ignore rule, get processed only on a machine allowed to hold them, and are removed once the Claude API diagnosis is complete.